**A skill I was supposed to review vanished from our org library queue before anyone got to it. Can the audit feed show which version it was?**

If the submission was withdrawn while still pending, the Compliance API logged it. Call `GET /v1/compliance/activities` and look for the activity type `org_library_submission_withdrawn`. It covers a skill or plugin submitted to the organization library and pulled back before any reviewer made a decision. The version you want is in `source_plugin_version_id`, a string identifying what had been submitted. The same record carries `source_plugin_id` for the member's own skill or plugin, plus a `reason` of `"requester"`, `"source_removed"` or `"unspecified"`.

```
GET /v1/compliance/activities?activity_types[]=org_library_submission_withdrawn
```